`Failed to authenticate. API Error: 401`, seen in Claude Code behind an LLM gateway, means that a credential was sent and then rejected. The gateway log tells you where the rejection happened. When the logged `401` names `api.anthropic.com` or your provider's endpoint, the gateway reached the upstream. The developer key, which authenticates the person to the gateway, did its job. The fault lies in the provider credential that the gateway holds and forwards with: it is wrong or still a placeholder.